"If I remove this conversation, do the attachments go with it, and can we get it back?" An operations manager at an architecture studio put that question to the engineer who was about to clear out a test conversation with Claude.

The attachments go, and nothing comes back. The Delete chat endpoint in Anthropic's Compliance API looks like this:

```
DELETE /v1/compliance/apps/chats/{claude_chat_id}
```

It permanently deletes the chat identified by `claude_chat_id` together with all of its associated messages and files. The operation is destructive and cannot be undone. If the studio wants to keep any attachment, the engineer should download it first through `GET /v1/compliance/apps/chats/files/{claude_file_id}/content`, and should confirm the chat ID before sending the request.